**Q: Our CLI opens a browser for Claude login. My plan is to let our server finish the flow while the CLI polls an endpoint until the result shows up. Any problem with that?**

Yes, don't build it that way. With Sign in with Claude (currently in beta), a CLI app that waits for the sign-in's result must not get that result from your back end, and polling is exactly the pattern to avoid. The risk is that someone else could sign in as your user.

The same rule covers desktop and mobile apps that wait on the outcome of a Claude sign-in. Polling is only one example: the warning applies to getting the result from your back end in general.